Transcripts and Safety Case summaries expire after 28 days in an EFS customer-owned storage bucket on Amazon S3 (Enterprise Frontier Safeguards, in beta), and their earlier versions are deleted 3 days later. The bucket's lifecycle rules treat other Safety Case files differently, your team's responses included. Those expire after 2,555 days, about 7 years, and each earlier version is kept for that same number of days after it stops being current.